**Q: Claude just mentioned something from a task I ran last week, in a brand-new Chat in Claude Desktop on third-party (3P). It never asked permission. Is that a bug?**

A: That's expected behavior in Claude Desktop 19.56994.0 or later. In those versions, Claude in a Chat conversation can search and read your other chats and tasks on the device, and it doesn't have to ask first. The history it searches is local, since no server-side index of past conversations exists. What Claude reads from an earlier chat or task becomes part of the current conversation, which goes to your configured inference provider. This access between chats and tasks can be turned off if you don't want it.